# How to turn evaluation results into examples for a Claude prompt

This procedure improves a prompt for Claude by adding examples, which are sample input/output pairs placed in the prompt text. It assumes that you run a prompt evaluation that produces an HTML report, where each row lists a test case, its criteria, Claude's output and a score. The running task is a prompt that writes meal plans for athletes.

1. **Run the evaluation** and open the HTML report.
2. **Find the best rows.** Look for outputs that scored 10. If nothing reached 10, take the highest score available. These pairs show Claude what "perfect" means for your specific task.
3. **Begin with one pair.** A prompt with a single example is a one-shot prompt, and it is the recommended starting point.
4. **Wrap the pair in XML tags.** The test case's input goes in `<sample_input>` and the winning response goes in `<ideal_output>`.
5. **Say why the output is good.** Directly after the closing `</ideal_output>` tag, add a brief explanation. It reinforces the qualities that made the output valuable and improves results further.
6. **Evaluate again.** Add more examples as needed, letting the new results decide which ones.

The finished block has this shape, with the bracketed lines replaced by text from your report:

```
<sample_input>
[input of the top-scoring test case]
</sample_input>
<ideal_output>
[meal plan that earned the top score]
</ideal_output>
This meal plan is well-structured, provides detailed information on food choices and quantities, and aligns with the athlete's goals and restrictions.
```

Repeat steps 2 through 6 as an iterative loop, testing after each change.